Version numbers are often written with a decimal point, which makes it easy to type 4.6 into a configuration file. For Claude Sonnet 4.6 on the Claude API, that habit produces a 404 Not Found, because `claude-sonnet-4.6` is not the model's ID. Replace the dot with a hyphen and the entry is right:

```json
{ "model": "claude-sonnet-4-6" }
```

The error type in the failing response is `not_found_error`, and its message starts with `model: <id>`.